**I'm certain I added my team's plugin marketplace to Claude Code last week, but `/plugin install` still tells me `Marketplace "<name>" not found`. What should I check?**

Check the spelling of the name. In a Claude Code session, list the marketplaces (plugin catalogs) you have added:

```text
/plugin marketplace list
```

Compare that output with the name after the `@` in your `/plugin install <plugin>@<name>` line, and rerun the install with the name spelled as listed. If the marketplace isn't in the list at all, it hasn't been added on this machine, so add it before you install.